A 400 error comes back when you try to interrupt a terminated thread in a Claude Managed Agents (beta) session. An idle child thread, meaning any idle thread other than the primary, is treated differently when it stopped with `end_turn` or `budget_reached`: the attempt simply has no effect. Both outcomes concern a `user.interrupt` event directed at a specific thread.